"Can one person really build something for a whole country?" A freelance programmer asks this while deciding whether to start a large public-interest project without a team. He is looking for an example with a known team size and a known timeframe.

One appears in the agenda of Code w/ Claude 2026 Tokyo. The description of the session by Ilham Firdausi Putra of Pasal.id says that a solo developer used Claude Code to build a national legal platform for 280 million Indonesians in one week at the Claude Code Hackathon. That claim supplies what he wanted: the team was one developer, the tool was Claude Code, the time was one week, and the intended audience was national. These figures come from the session description itself. The talk is titled "How I built a legal platform for 280 million people at the Claude Code Hackathon."